Lucia, creative director at a skincare brand, is preparing a holiday email series. The brief sits in one app, the logos in another, the graphics get made in a third, the emails go through a fourth, and feedback happens in team chat.

Anthropic's Marketing plugin works with an MCP server, a connection to an outside tool, for each of those steps:

- Notion is for accessing briefs, style guides and campaign documents.
- Figma is for accessing design files and brand assets.
- Canva is for creating and editing design assets.
- Klaviyo is for drafting and reviewing email marketing sequences and campaigns.
- Slack is for sharing drafts, reports and briefs with the team.

The two design tools have different roles in the plugin. Lucia would use the Figma connection to reach existing files and brand assets, and the Canva connection to make or change an asset.